**Only the opening of the conversation is being reused**

Tomás runs a recipe assistant on the Messages API. To save money, he tagged the user's first message so that Claude wouldn't process it again. Twenty messages later, everything after that opening is still uncached.

The behavior follows from how prompt caching works. A `cache_control` marker shows where the text to cache ends, and the API caches everything from the start of the request up to that marker. When Tomás places the marker by hand on one fixed message, later turns add messages after it, and those newest messages aren't cached.

In a growing conversation, the text worth caching is the whole conversation so far. Automatic caching handles that: Tomás passes `cache_control` to `messages.create()` next to `model` and `messages` on every request, and the API places the marker at the end of each request.